**How many times an outcome is evaluated and revised**

An outcome defined for an agent in the Claude API's beta Managed Agents goes through cycles of evaluation followed by revision. Three such cycles are allowed before giving up unless the request says otherwise, and the count can be raised as high as 20. The setting that controls this is `max_iterations`, an optional field of the `user.define_outcome` event placed in the `initial_events` of Create Deployment (`POST /v1/deployments`).